Slack's 3-second window for acknowledging an event can be met without keeping a connection open or running a database. In one Claude Managed Agents sample, the handler starts a session, records the Slack channel and thread in session `metadata`, and acks in time. The answer goes out later, once the `session.status_idled` webhook looks up that metadata and posts to the thread. The stateless Bun webhook bridge that replies to Slack `@mentions` this way is the `slack/` quickstart in Anthropic's claude-quickstarts repository.